Hannah, a researcher who writes analysis code, learns that her institute has an AI proxy but that nothing was preconfigured on her machine. She is drafting a request to the team that runs it and wants to ask for everything in one message.

The proxy is an LLM gateway, placed between Claude Code and the model provider. To configure Claude Code for it herself, Hannah needs two things from the gateway team. The first is the gateway's base URL, which goes in `ANTHROPIC_BASE_URL`. The second is a credential: either a key or token string, or a command that fetches one. Every gateway connection needs these two settings.

It's worth asking which kind of credential it is, because that decides where it goes: `ANTHROPIC_AUTH_TOKEN`, `ANTHROPIC_API_KEY`, or an `apiKeyHelper`.